**The checklist says done, but the program has one more item**

A developer at a penetration-testing consultancy keeps a rollout checklist for the firm's Google Cloud project. Its last line is connecting the project to Anthropic for the Cyber Verification Program, and the Verification Portal now shows the status **Linked**. He is about to close the ticket.

The checklist is one line short. For the Cyber Verification Program, linking an AWS account or a Google Cloud project leaves a separate task: turning on program access for the linked account. The link comes first, and switching on access follows it.

He adds that task and follows the instructions titled "Turn on program access for the linked account." He also notes that a link made for a program belongs in the Anthropic organization that has the program or is applying for it.